**346,763 installs**

The figure 346,763 was the install count displayed on one listing in the Claude plugin marketplace on claude.com. The plugin behind the number supplies an autonomous agent that concentrates on recently modified code and refines it for clarity, consistency and maintainability, keeping the original behavior unchanged. The listing that showed those 346,763 installs belonged to Code Simplifier.